For PowerPoint, Excel, Word or PDF work on Claude Platform on AWS, the pre-built Agent Skills for those four formats are ready with no additional setup. Custom Skills are supported too. A developer who already uses Skills on the first-party Claude API keeps the same request parameter for either kind, which is `container.skills`.